# Annotated terminal session: setting up `ant` on a Mac

`ant` is the CLI for Claude Platform. These notes follow one developer preparing a Mac for local work with the Claude API.

**Picking an install route.** Homebrew is available on macOS and takes one line:

```bash
brew install anthropics/tap/ant
```

This developer prefers to build from source, which is possible with Go 1.26.11 or later:

```bash
go install github.com/anthropics/anthropic-cli/v2/cmd/ant@latest
```

**Making the command reachable.** The install finishes, yet the shell cannot find `ant`. The binary went to `$(go env GOPATH)/bin`, which is where `go install` places it, and that directory was missing from `PATH`. One command adds it:

```bash
export PATH="$PATH:$(go env GOPATH)/bin"
```

The step can be skipped on a machine where the directory is already on `PATH`.

**Signing in.**

```bash
ant auth login
```

The browser opens. Because this is a first sign-in and the developer belongs to two organizations, there is an organization to select, followed by a workspace. Someone with a single organization selects just the workspace. Signing in this way is the recommended approach for local development.

**One last check.** The developer remembers setting `ANTHROPIC_API_KEY` earlier in this shell. That matters, because the SDK and the CLI use signed-in credentials automatically only when the variable is not set. With the variable present, it overrides the sign-in, so the developer removes it from the session before running any code.